**Troubleshooting: an advisor tool loop fails after a `max_tokens` cutoff**

*Setting.* A Python agent loop calls `client.beta.messages.create` on the Claude Messages API with the beta header `advisor-tool-2026-03-01`, a `claude-haiku-5-5` executor (the model doing the task), `max_tokens=4096`, and an `advisor_20260301` tool pointing at `claude-opus-5-6` as the advisor model it can consult. The loop runs for at most `MAX_TURNS` passes, 10 in Anthropic's example.

*Symptom.* A response stops with `max_tokens`, the loop sends `messages` again unchanged, and the request is rejected.

*Cause.* The loop had appended the cut-off assistant turn, so it became the final message. A truncated assistant turn in that position is a prefill, and Claude 4.6 and later models refuse prefills. Re-sending unchanged is correct for `pause_turn`, where a server tool call is pending and the API completes it, but not for truncation.

*Fix.* Let only `pause_turn` and `tool_use` keep the loop going:

```python
messages.append({"role": "assistant", "content": response.content})
if response.stop_reason == "pause_turn":
    continue
if response.stop_reason != "tool_use":
    break
```

After a `tool_use` stop, the loop appends its `tool_result` blocks as a user message, followed by the advisor reminder when `turn == NUDGE_TURN - 1 and not advisor_called` holds. Here `NUDGE_TURN` is the turn that the reminder precedes.

Once the loop has broken on `max_tokens`, choose one recovery:

- Remove the truncated assistant turn from `messages` and repeat the request with a larger `max_tokens`.
- Keep the partial turn and add a new user message so the model continues. This option is open only when the partial turn holds no `tool_use` block.